The chat panel and the sessions list are two parts that the Claude Code extension adds to VS Code. The chat panel displays your conversation with Claude and can sit in an editor tab or in a sidebar. The sessions list shows past and running conversations for the folder you have open, and you open it with the Claude icon in the Activity Bar. A separate control, the **Session history** button, finds a past conversation.